**When your configuration is gone from Claude Code's `~/.claude.json`**

Configuration that has disappeared from `~/.claude.json` may survive in an older copy. Claude Code's recovery order begins with a `.claude.json.corrupted.<timestamp>` file that still contains it, located in your home directory or `~/.claude/backups/`: repair the JSON, then copy the result over `~/.claude.json`. A `.claude.json.backup.<timestamp>` file holding your configuration is the second choice, handled with identical steps. If no copy has what you need, rename `~/.claude.json` and rebuild your MCP server entries using `claude mcp add`.